Developers who prefer to edit the code themselves, instead of having a Claude Code plugin build the agent, can still start from the open-source Claude for commerce reference. A merchant agent, for example, needs the merchant backend interface implemented over the store's services; a shopping agent needs the shopping one. Systems the business lacks get turned off through configuration flags, and the brand name, assistant name, and voice get set to match the business. This route is the blueprint's by-hand adaptation.